A campground reservation system has a Ruby worker and a Java worker sharing one deployment template. The operator wants no region hard-coded and asks where each will look for one when calling Claude.

An SDK client for Claude in Amazon Bedrock takes its region from the value given at creation or from the `AWS_REGION` environment variable. When neither is present, every SDK except Java tries `AWS_DEFAULT_REGION`, so the Ruby worker has that fallback.

The Java SDK consults the environment only when the code calls `BedrockMantleBackend.fromEnv()`:

```java
AnthropicClient client = AnthropicOkHttpClient.builder()
    .backend(BedrockMantleBackend.fromEnv())
    .build();
```

That method relies on the default AWS Region provider chain, which additionally checks the AWS config file and EC2 instance metadata. Setting `AWS_REGION` in the template and building the Java client with `fromEnv()` covers both workers.